An operations trainer draws her workflows in a separate drawing tool, exports them as pictures and pastes them onto slides. Whenever a step is renamed, she has to go back, redraw, export and paste again.

Claude for PowerPoint removes that loop. The add-in, offered on Pro, Max, Team and Enterprise plans, converts bullet points into diagrams, process flows or native PowerPoint charts. With the steps written as bullets, she asks: "Turn these bullets into a process flow diagram." For numbers, a prompt such as "Create a bar chart comparing Q1 to Q4 performance" yields a chart. What Claude produces is not a static image. The visuals can be edited directly, so when a step changes its name next month she can correct the wording on the slide itself.